Update Bundle Repositories, the beta Claude API endpoint at `POST /v1/organizations/claude_tag/bundles/{bundle_id}/repositories`, does not work on every Claude Tag Bundle. It normally replaces the GitHub repositories that a Bundle grants Claude write access or read-only access to, but some Bundles are managed in claude.ai. An update aimed at one of those Bundles returns HTTP 400.